`betas`, `user_profile_id` and `billing_policy` are the three arguments that turn an ordinary Python SDK message call into one billed to a linked customer under Linked billing (beta, Claude API). They go to `client.beta.messages.create` next to `model`, `max_tokens` and `messages`. Real money is charged, including when the linked organization is only your test customer.

```python
client = anthropic.Anthropic()

message = client.beta.messages.create(
    model="claude-opus-5-6",
    max_tokens=1024,
    messages=[{"role": "user", "content": "Hello, Claude"}],
    betas=["user-profiles-billing-2026-10-01"],
    user_profile_id="uprof_01HV9Z",
    billing_policy={"type": "billing_policy", "bill_to": "user_profile"},
)

for block in message.content:
    if block.type == "text":
        print(block.text)
```